**Could someone show me, in Python, how the saved text gets plugged into a "please continue" message for Claude Opus 5.6?**

Claude 4.6 and later models take the continuation as a user message. A sample prompt reads: "Your previous response was interrupted and ended with [previous_response]. Continue from where you left off." Replace the placeholder with the text you captured. With the Anthropic Python SDK:

```python
import anthropic

client = anthropic.Anthropic()
saved = "...text received before the error..."

with client.messages.stream(
    model="claude-opus-5-6",
    max_tokens=1024,
    messages=[
        {
            "role": "user",
            "content": f"Your previous response was interrupted and ended with {saved}. Continue from where you left off.",
        }
    ],
) as stream:
    for text in stream.text_stream:
        print(text, end="", flush=True)
```

Claude 4.5 and earlier models recover differently, with the partial text starting a new assistant message. Skip this prompt for streams that use structured outputs or strict tools, which should be discarded and sent again.